The weekly metrics chart for a museum's exhibit-research agent shows a single bar labeled "event", with every notification from Anthropic counted under it. The developer wanted separate bars for agents starting, waiting and finishing.

The chart groups on the wrong field. A Claude Managed Agents webhook payload has two fields called `type`. The top-level one is just `"event"`. The specific kind, such as `session.status_idled` or `session.status_terminated`, sits one level down in `data.type`, and that is the field a handler should switch on or count by.

With the Python SDK, after `client.beta.webhooks.unwrap()` has verified the signature and returned the parsed event:

```python
event = client.beta.webhooks.unwrap(
    request.get_data(as_text=True),
    headers=dict(request.headers),
)
counts[event.data.type] += 1
```

Here `counts` is the application's own tally and `request` is the Flask request. An endpoint receives only the `data.type` values it is subscribed to, so a missing bar may mean a missing subscription.